The path at the start of the 400 error `only when the call's tool is a custom tool that the request defines` identifies a running result, a `tool_result` with `status: "running"`. In the Claude Messages API, a call with such a result needs its tool defined as a custom tool for as long as the result is in `messages`. The flagged block may be old, even when the request sends no new result. A path of `messages.2.content.0`, for example, means the first block of the third message.